**Five ways to run parallel work in Claude Code**

Subagents, agent view, agent teams, dynamic workflows, and projects are Claude Code's five approaches to working on several tasks at once. Two things separate them. The first is how involved you stay, which ranges from steering each conversation yourself to letting Claude coordinate a group of workers. The second is whether the work runs on your machine or in the cloud. Availability also varies: agent view is a research preview, agent teams are experimental and disabled by default, and projects are in public beta on Pro, Max, Ultra, Team, and Enterprise.